# Choosing an executor and an advisor among the 5.2 models

The advisor tool, which is in beta, involves two model settings. The executor is the model that runs your request, and the advisor has a separate `model` value. Once the executor is Claude Fable 5.2, the advisor can be only `claude-fable-5-2` or `claude-mythos-5-2`.

| Advisor | Claude Fable 5 executor | Claude Fable 5.2 executor |
|---|---|---|
| Claude Fable 5 | Accepted | 400 error |
| Claude Opus 5.5 | Accepted | 400 error |

A setup that worked before the upgrade therefore breaks if only the executor's model name changes. Update both names together.

## Is Claude Mythos 5.2 open to you?

Claude Mythos 5.2 is the counterpart to Claude Fable 5.2, and it is limited to organizations verified through Anthropic's verification programs, such as the Cyber Verification Program. A team on Claude Mythos 5 should confirm its organization's access before making this Python edit:

```python
model = "claude-mythos-5"  # Before
model = "claude-mythos-5-2"  # After
```

## What a Mythos executor inherits

The advisor restriction also binds a Claude Mythos 5.2 executor, which needs one of the same two models as its advisor. It is one of four changes common to both upgrade paths, Claude Fable 5 to 5.2 and Claude Mythos 5 to 5.2. The remaining three are these:

- Forcing a tool through `tool_choice` (`any` or `tool`) produces a 400 error.
- Thinking blocks, which preserve earlier reasoning, become invalid when earlier turns are edited.
- Computer use moves from `computer_20251124` to the `computer_toolset_20260801` toolset. The older tool returns a 400 error on all platforms but Amazon Bedrock.